**Q: I always thought Claude's file reads were all-or-nothing. Can it pull just a slice of a long log file?**

It can read a slice. The `Read` tool in the Claude Agent SDK for Python takes two optional integers for that purpose: `offset` is the line number where reading begins, and `limit` is how many lines to read. Both count lines, not bytes. The remaining field, `file_path`, names the file and has to be an absolute path.

This input asks for 50 lines beginning at line 200:

```python
{
    "file_path": "/var/log/app/server.log",
    "offset": 200,
    "limit": 50,
}
```

Because `offset` and `limit` are optional, an input with only `file_path` is valid too.